**App-wide default keys in Claude Code**

Pressing Ctrl+C in Claude Code cancels whatever operation is current, through the action `app:interrupt`. Two presses of Ctrl+D inside 800ms confirm an exit, which is `app:exit`, although in most dialogs the second press closes the dialog. Neither key can be rebound, since both are reserved. Ctrl+O switches the verbose transcript on or off via `app:toggleTranscript`, and Ctrl+] brings back the session's latest artifact via `app:openArtifact`. Forcing the terminal to redraw is `app:redraw`, unbound by default. All five actions belong to the `Global` context, which covers the entire app.